**Claude Tag can't clone a repository**

Kenji, a mobile developer, asks Claude in Slack to fix a bug, and the thread replies with a message starting "Claude couldn't clone a repository for this session." He needs to know whether to try again or escalate.

In Claude Tag, the Slack app he mentions as `@Claude`, this means the clone failed when the session started. A one-off failure is transient; a GitHub rate limit is one example. Kenji should wait a few minutes, then mention `@Claude` in the same thread to retry.

A pattern calls for a different response. If the same repository fails every time, it usually isn't granted for this channel, or the connection it depends on needs to be reconnected. Kenji should take that to his admin, the person who manages the organization's Claude account at claude.ai, who is often not the Slack administrator.